For the third week running, a revenue analyst at a publishing house has given Claude Cowork the same corrections while answering data questions: use the team's fiscal calendar, lead with the driver, put the SQL last. He keeps the list on a sticky note.

Those corrections belong in a skill. A plugin skill such as `/write-query`, from the Data plugin, is a starting point that he can customize with his own practices and expertise. He can also save the work done in a task as a skill of his own. At the end of a task that went well, he types:

```
Make what we've done in this task so far into a skill, or edit the /write-query skill with my feedback.
```

It takes a few minutes of conversation, and the skill runs with his standards from then on.